# Design Note: Streaming or Non-Streaming with Server-Side Fallback

Server-side fallback, a Claude API beta (header `server-side-fallback-2026-07-01`), moves a refused request to a fallback model and marks the handover with a `fallback` block in `content`. The two response modes treat a refusal partway through the output differently.

**Partial output.** A non-streaming response drops what the first model wrote. The `fallback` blocks open `content`, and the fallback model's content follows, produced without the discarded output. Dropped output is still charged and still visible in `usage.iterations`. A stream withdraws nothing that it has delivered. The retry proceeds on the same stream after a `fallback` block, which is sent as `content_block_start` and `content_block_stop` without deltas.

**What the second model builds on.** On a stream, the fallback model picks up from the first model's `text` blocks alone. Blocks of other types remain in `content` unread by it. Enabling Resumable Messages changes the rules for which blocks remain.

**Tools.** A fallback model can call tools just as the requested model can. The modes differ when a refusal lands inside an unfinished tool-use block. A stream returns the refusal without retrying, whether the tool is a client, server or MCP tool, and the block's input may be truncated. That refusal can still carry a token for the application's own retry. A non-streaming request without a schema gets its retry at the same point.

**Schemas.** With structured outputs or strict tool use, and a requested or fallback model later than Claude 5.5, two cases block fallback on streams only: a refusal that interrupts a strict tool call, and a refusal after text has been delivered on a request with a JSON output format.

**Consequence.** A streaming client has to accept an answer written by two models and handle these unretried refusals itself.